**We pinned our Claude Managed Agents SDK a while back and serve calls with `EnvironmentWorker` in Go. Can we enable async tools on the pinned version, and where do I look for concurrency?**

Update first. In Claude Managed Agents (beta), anyone who serves calls with `EnvironmentWorker` or the session tool runner should move to the latest version before using async tools, the session setting that lets the agent keep working while its tool calls run.

For how many calls run at the same time, look at the option that both of them have. Its name in Go is `MaxConcurrentCalls`. TypeScript spells it `maxConcurrentCalls`, and the base name is `max_concurrent_calls`.